**Am I right that one dead parameter doesn't kill a whole design-space-explore run?**

You are right. In Anthropic's Claude for Manufacturing plugin, the design-space-explore skill says that a requested parameter which does not drive geometry is no reason to abandon the run. Variants are generated for the parameters that do drive geometry, and the ones that were requested but cannot be honored are named as `requested_not_driving` on the manifest. That entry allows `trade-study-report` to state that part of the requested design space was not actually explored. Without it, the report would silently show fewer rows with no explanation.